A real-time operational board for Zoom Phone can take its input from webhook events matching `phone.*`, and an SMS engagement workflow can combine the `zoomphonesms://` URI scheme with `zp-sms-log-event`. Both designs come from the scenario list of a skill in the Zoom plugin for Claude, one of the partner-built plugins in Anthropic's knowledge-work-plugins repository. That skill is `build-zoom-phone-integration`.